**I've always looped over `asyncio.as_completed()` when hitting lots of endpoints. Why did Claude drop it in that cookbook code review?**

The review appears in the Claude Cookbook "Memory & context management with Claude Sonnet 4.6" (published May 22, 2025), where the model examined an async Python API client and replaced `asyncio.as_completed()` with `asyncio.gather()`. Its reasons were that `gather()` returns results in order, handles the concurrency, and is simpler and cleaner when the goal is to fetch many endpoints and return everything together:

```python
results = await asyncio.gather(*tasks)
```

That judgment was limited to this use case. The same review kept `asyncio.as_completed(tasks)` in its alternative design, guarded by an `asyncio.Lock`, for code that absolutely must accumulate results on the instance, such as streaming or progressive updates.